**Making every new thread in a channel start on Sonnet**

*I keep asking for Sonnet thread by thread. Can it stick for the whole Slack channel? A teammate tried elsewhere and Claude refused.*

Yes. In Claude Tag (Team and Enterprise plans), a channel's default model is the one its new threads start on. Mention the channel in your request, not only the thread:

```text
@Claude use Sonnet for this thread, and make it the default model for this channel.
```

Claude sets the default, and new threads begin on it. Your teammate may have hit an admin restriction: when an Owner or a Claude Tag admin has set **Channel member edits** to **Block** for a channel, Claude declines to set that channel's default. In that situation you can still ask for the thread alone.